# Questions about starting PR Steward with `@claude steward`

PR Steward is the Claude Code feature that watches GitHub pull requests. You ask it to start by commenting `@claude steward` or by adding the `claude-pr-steward-watching` label.

**Can anyone start it?**
No. `PR Steward didn't start: only someone with write access` means that a person with write access has to add the label or post the comment.

**What should I do after `Claude PR Steward couldn't start, so it isn't watching this pull request`?**
Try again with either the label or the comment.

**PR Steward just started on many pull requests in my organization and skipped mine. What now?**
Comment `@claude steward`. Should the label still be missing, repeat the comment later.

**Does it start by itself after we fix `your organization has no extra usage available`?**
An Owner first adds usage credits or raises the spend limit at claude.ai/admin-settings/usage (**Organization settings > Usage**). What follows depends on how the start was triggered. If you had asked for it, you need to ask again. If you hadn't, the next push starts it. A bot's pull request needs the `@claude steward` comment instead.

**Does it start on pull requests from `github-actions[bot]`?**
It doesn't start on them by itself. A comment of `@claude steward` starts it on the pull request where you post it.

**When should I think before commenting?**
Consider the effect after `PR Steward didn't start: it pushes commits to a pull request's branch` on a bot's pull request. PR Steward couldn't determine from GitHub that the bot created the branch or pushed to it last, and a person's push can cause this. Post the comment if you want PR Steward to push to that branch as well.